Sometimes a user working inside an app shown in Claude wants Claude itself to take the next step, such as turning a shopping list into a dinner plan after a button click. The feature that covers this is messaging from an MCP App to Claude. It applies to developers whose MCP App already renders in Claude. The message comes from the view, the term for a single rendered copy of the app's UI, through the `app.sendMessage` call. The user has to agree before Claude does anything with it.